**Timestamps that don't match the request**

Lena organized an internal hackathon from 09:20 to 17:45 UTC and wants the total tokens used in that window. She sends this to the Claude API's beta usage analytics endpoint:

```
GET /v1/organizations/analytics/usage?starting_at=2026-04-10T09:20:00Z&ending_at=2026-04-10T17:45:00Z
```

The row that comes back covers 09:00 to 17:00. That is expected: when `time_bucket_width` is omitted, each row aggregates the requested range with `starting_at` and `ending_at` each rounded down to the hour, so the report covers whole hours. To include the last 45 minutes, Lena can set `ending_at` to 18:00. For finer detail she can add `time_bucket_width=1m`, which returns rows per minute for a range of at most 24 hours, or 6 hours when grouping by `claude_project_id` or a tag. The endpoint takes an Admin API key or a key with the `read:analytics` scope, and returns a 400 error to organizations with HIPAA readiness enabled.